An agent that can run arbitrary bash can also print its own environment variables, and a platform engineer wants to know what it would find and how far that would reach. The docker-memory demo in Anthropic's claude-quickstarts repository splits access across three credentials, each with its own blast radius.

The org credential (`ant auth login` or `ANTHROPIC_API_KEY`) runs `ant apply` and creates sessions, and it never reaches the sandbox host. The environment key lives only in the `start.sh` poller and can only claim work. Each container holds only its own session's token.

So an agent reading its environment finds that token alone, and it cannot claim other sessions' work or read their memories. The memory endpoints also reject the environment key outright.